**Q: Our agent's output tokens climbed on small text-file tweaks after we switched to Claude Fable 5.1. Is there a cheap fix?**

The likely cause is whole-file rewriting. Claude Fable 5.1 is more prone than Claude Fable 5 to write out an entire text file instead of making a targeted edit. You usually end up with the same file, but the rewrite spends more output tokens and time, unless the file is short or most of it is changing anyway. Append this instruction to the system prompt or the first user message:

```text
The number of tokens used to edit files is best minimized, all else being equal. Therefore, when it will not affect the end result, try to surgically edit a file rather than rewrite the entire thing.
```

With it in place, Claude Fable 5.1 behaves like Claude Fable 5 on small and medium changes.